**There's a URL in our runbook ending in `tags[claude_apps][cost_code][]=` with nothing after the equals sign. Typo?**

The empty value is deliberate. `tags[claude_apps][cost_code][]=` is the URL form of a `claude_apps` filter with an empty value in the Usage and Cost Analytics API, where `cost_code` is the tag key. Start from a request grouped by `tags.claude_apps[cost_code]`, group by `actor` in place of the tag, and add that filter. The report then shows who has usage with no tag value, such as usage not assigned to a department. Some cost has no tag value even for a member who tags all their work. Reports with chat and session tags are in beta for eligible Claude Enterprise organizations.